**Waiting for the whole JSON before mapping it to a class**

A Java service that streams a structured outputs reply from Claude holds only pieces of the JSON while events are still arriving. Deserializing has to wait until the complete response is in hand, so the pieces need somewhere to build up. In the Claude Java SDK, that place is `MessageAccumulator`: use it to collect the JSON strings from the stream, and move on to deserialization once everything has been accumulated.